Once a year, a nonprofit's grants team compiles the funder research it did with Claude's browser side panel into a handbook. The developer intends to run a single big export in December.

A yearly pull will probably come up short. Claude in Chrome conversations are available to Claude Enterprise organizations through the Compliance API, but two things can remove them first. Retention can take conversations out of the API before they are exported. Users can also delete them: after someone deletes a remote session (a Cowork session in the cloud) or a chat, the API stops returning its message content. Run the export on a regular schedule and build the handbook from the stored copies. Each run should cover local sessions (`claude_in_chrome`), all `cowork_remote` sessions and all chats.